`/fork [prompt]` copies the current Claude Code conversation into a new background session while you keep working in the original. If you pass a prompt, the copy starts working on it immediately. If you pass none, the copy waits in agent view for its first prompt. When agent view is turned off, `/fork` starts a forked subagent instead.

```
/fork write tests for the parser we just discussed
```